For a person whose slides must follow brand guidelines, the timing matters: the deck can be on-brand from the moment it begins to take shape. Claude makes this possible by generating slides that match the guidelines when the user describes what is needed. The product that keeps everything on-brand from the start in this way is Claude for PowerPoint, known also as Claude in PowerPoint.